**Building a `BetaManagedAgentsGitHubRepositoryResourceParams`**

`BetaManagedAgentsGitHubRepositoryResourceParams` is constructed through its `builder()` and represents one GitHub repository to mount on a Claude Managed Agents session. In Java, `url` gives the repository's address, `mountPath` the path where it is mounted, and `authorizationToken` the GitHub token. The class is part of the SDK's beta sessions models.

```java
import com.anthropic.models.beta.sessions.BetaManagedAgentsGitHubRepositoryResourceParams;

var repo = BetaManagedAgentsGitHubRepositoryResourceParams.builder()
    .url("https://github.com/org/repo")
    .mountPath("/workspace/repo")
    .authorizationToken("ghp_your_github_token")
    .build();
```